Mei inherited an old script that sends a bare sentence as the prompt to Claude's Text Completions API, and every call comes back as an error. The prompt format is the likely cause. As described in the evaluation answers of the Claude Cookbook guide "Retrieval augmented generation" (July 2, 2024), a Text Completions prompt that lacks the "\n\nHuman:" and "\n\nAssistant:" turns results in an API error. Those markers indicate where the human input starts and where the assistant's response starts.

Her prompt text should carry both turns, each preceded by two newline characters:

```
\n\nHuman: List three uses for leftover sourdough starter.\n\nAssistant:
```

With the question placed after "\n\nHuman:" and the "\n\nAssistant:" turn following it, the prompt has the turns that the Text Completions API expected as of that date.